**Meaning of a `2xx` response in MCP webhook delivery**

A `2xx` response from a webhook endpoint, under SEP-3415 (MCP Events Extension, 2026-10-05), tells the MCP server that the event was accepted and needs no retry. The endpoint SHOULD NOT send it until the event is durably persisted or forwarded. At-least-once delivery covers only the hop between server and endpoint, so delivery to the agent depends on the endpoint honoring this contract. If the endpoint acknowledges an event and then loses it, recovery rests on the client's last persisted cursor, which may predate that event.